Before investing in containers, a developer building a documentation-linting agent wants a quick trial worker on a spare machine. She has run `cma-server-admin bootstrap` against her self-hosted Claude Managed Agents server.

She opens a new shell where `ANTHROPIC_API_KEY` isn't set, which keeps the server API key out of the worker's variables. There she runs the three printed `export` lines, for `ANTHROPIC_BASE_URL`, `ANTHROPIC_ENVIRONMENT_ID` and `ANTHROPIC_ENVIRONMENT_KEY`. She skips the printed start command and uses these:

```bash
mkdir -p "$HOME/cma-workspace" "$HOME/.config/cma"
cat > "$HOME/.config/cma/worker.inputrc" <<'EOF'
$include /etc/inputrc
set disable-completion on
EOF
histchars= HISTFILE=/dev/null INPUTRC="$HOME/.config/cma/worker.inputrc" \
  ant beta:worker poll --workdir "$HOME/cma-workspace"
```

The `mkdir -p` step is needed because the worker doesn't create its working directory. This setup is for local experiments only.